**Briefing: Claude Desktop reaches Linux in beta**

Anthropic announced on June 30, 2026 that Claude Desktop, its desktop application for Claude, had become available on Linux. The release is a beta. It puts three things in a single app: chat, Claude Cowork, and Claude Code.

*What changes for Linux users.* With the Linux build, a person can work with Claude in a dedicated app instead of keeping it in a browser tab or running it in the terminal.

*Where it runs.* Two distributions are named for the beta, Ubuntu and Debian. Two processor architectures are named as well, x64 and arm64.

*How it compares with the other desktop versions.* Anthropic says that chat, Claude Cowork, and Claude Code work on Linux the way they do on macOS and Windows. That statement carries two exceptions, Computer Use and dictation, which are left out of the match with the macOS and Windows apps.

*Who can use it.* According to Anthropic's announcement of the beta, chat, Claude Cowork, and Claude Code are available on all paid plans.

*Key details at a glance:*

- Product: Claude Desktop for Linux
- Status: beta, announced June 30, 2026
- Distributions: Ubuntu, Debian
- Architectures: x64, arm64
- Included: chat, Claude Cowork, Claude Code
- Exceptions to macOS and Windows behavior: Computer Use, dictation